Six findings make up the analysis that the chief of staff agent example in Anthropic's claude-cookbooks repository requests when scanning the talent market. Claude is told to cover how much talent is available in target markets, competitive salary ranges, the skills and experience levels required, an estimated time to hire, and recommended sourcing channels. A final item, top candidate profiles, is conditional and is marked "(if using GitHub)". These six points appear under the heading line "Analyze and report on:" in the prompt of the `talent-scan` command.